Qodo Skills is a plugin listed in the claude.com marketplace. Its listing describes it as "AI agents that integrate code quality, testing, security, and compliance checks into your SDLC," where SDLC stands for software development lifecycle. The plugin works by connecting Claude Code to the Qodo platform, so those four kinds of checks become part of a developer's workflow.